`thread.send(...)` is the awaited call in the TypeScript helper for message threads (beta) on the Claude Messages API, available in `@anthropic-ai/sdk` 1.2.0 or later. It sends one turn. The helper itself is built by `client.beta.messages.thread({...})` with no `await`, taking the model, token limit, cache setting, system prompt and the camel-case option `unsupportedRequestBehavior`.

```typescript
import Anthropic from "@anthropic-ai/sdk";

const client = new Anthropic();

const thread = client.beta.messages.thread({
  model: "claude-opus-5-6",
  max_tokens: 16000,
  cache_control: { type: "ephemeral" },
  system: "You are a travel assistant. Keep replies short.",
  unsupportedRequestBehavior: "continue_unthreaded",
});

await thread.send({ role: "user", content: "I am planning a week in Lisbon." });
const reply = await thread.send({ role: "user", content: "What should I see first?" });
```